Some replies in a home renovation advisor never reach the screen. The interface waits for Claude's reasoning to finish before it reveals the answer, and on certain questions no reasoning ever shows up.

The app calls `claude-opus-5-6` through the streaming Messages API with `thinking={"type": "adaptive", "display": "summarized"}` in the Python SDK. Under adaptive thinking, Claude determines whether to think, so a response may contain no thinking block at all. When Claude Opus 5.6 does think, the order is predictable: the `thinking` block streams first and the `text` block comes after it.

The interface should handle both cases by checking `content_block.type` in each `content_block_start` event. A `thinking` type opens the reasoning panel. A `text` type starts the answer immediately, whether or not a thinking block came before it.